**Replacing a fixed sleep**

A podcast network's internal digest summarizes the cloud sessions its engineers start. Fetching a transcript right away often fails, so the developer added a 30-second sleep, which helps only some of the time.

The session's `status` is a better signal than a timer. A remote session (one that runs in the cloud, with a `cse_...` ID) has no transcript while it is `pending`. Until it starts, the Compliance API endpoint `GET /v1/compliance/apps/sessions/remote/{session_id}/messages` returns 404 with the message `Remote session not found.`

The developer should read the status from `GET /v1/compliance/apps/sessions/remote` and retry once the session has left `pending`. That check matters because the same message appears when the session does not exist, has been deleted, or belongs to an organization the key cannot read. A session that has dropped out of the list was deleted, and waiting will not bring back its transcript.